Consider an agent that only writes and edits code and has no reason to go online. In Claude Managed Agents (beta), its web fetch and web search tools should stay off, as they are meant to be on only when a job needs the web. Pairing that with the `auto` permission policy, which lets calls pause for approval, gives this entry in the `Tools` list of the C# call `client.Beta.Agents.Create`, built from `BetaManagedAgentsAgentToolset20260401Params`:

```csharp
Tools =
[
    new BetaManagedAgentsAgentToolset20260401Params
    {
        DefaultConfig = new() { PermissionPolicy = new BetaManagedAgentsAutoPolicy() },
        Configs =
        [
            new BetaManagedAgentsWebFetchToolConfigParams { Enabled = false },
            new BetaManagedAgentsWebSearchToolConfigParams { Enabled = false },
        ],
    },
],
```